**Turning an existing tool into a function for Claude's scripts**

An expense lookup tool that works with ordinary tool use can also be run in a loop by a script that Claude writes, with no model round trip per call. The Claude API feature is programmatic tool calling, and enabling it takes two edits to the request. First, add the `code_execution` tool (`code_execution_20260120` or later) to `tools`. Second, give the lookup tool an `allowed_callers` field, which specifies the contexts that can call it. Claude Haiku 4.5 accepts that tool version but doesn't support the feature; `claude-sonnet-5-6` does.

```json
[
  { "type": "code_execution_20260120", "name": "code_execution" },
  {
    "name": "get_expenses",
    "description": "Returns one employee's expense line items as JSON.",
    "input_schema": {
      "type": "object",
      "properties": { "employee_id": { "type": "string" } },
      "required": ["employee_id"]
    },
    "allowed_callers": ["code_execution_20260120"]
  }
]
```